Linking an architecture decision to related epics and tickets, and creating implementation tasks for it, depends on a connected project tracker, whose placeholder is `~~project tracker`. Searching earlier Architecture Decision Records (ADRs) and design docs and finding relevant technical context depends on a connected knowledge base, whose placeholder is `~~knowledge base`. Both conditional instructions to Claude come from `/architecture`, a skill of the Engineering plugin in Anthropic's anthropics/knowledge-work-plugins GitHub repository.